Whether to pass a key in code or leave it out depends on one question: must this Python program inject a particular Claude API key? If so, the Anthropic Python SDK takes it through `api_key`. If not, the constructor stays empty and any of three sources can supply credentials: an `ant auth login` profile, the variable `ANTHROPIC_AUTH_TOKEN`, or the variable `ANTHROPIC_API_KEY`.

```python
import anthropic

client = anthropic.Anthropic()                        # environment credentials
client = anthropic.Anthropic(api_key="your-api-key")  # specific key injected
```